**Forum thread: moving a federated batch job from one Claude workspace to another**

**Question.** Our batch job authenticates to Claude Platform through Workload Identity Federation (WIF). It runs in an `analytics` workspace and has to move to `reporting`. Neither is the organization's default workspace. What changes on the identity side? Our tooling is TypeScript and Go.

**Accepted answer.** The job's federated token acts as a service account, a non-human identity with an ID that begins with `svac_`. That account has to be a member of a workspace before the token can act there. Only the default workspace comes with an implicit membership, so `reporting` needs an explicit one. With an `org:admin` OAuth token, the Admin API calls are:

1. `GET /v1/organizations/service_accounts/{service_account_id}/workspaces` shows the memberships.
2. `POST` to that same path adds the new membership.
3. `DELETE /v1/organizations/service_accounts/{service_account_id}/workspaces/{workspace_id}` removes the old one.

The account record itself is read with `GET` and updated with `POST` on `/v1/organizations/service_accounts/{service_account_id}`. The federation rule is also enabled per workspace, so check that it covers `reporting`.

**Follow-up.** What if we want a fresh identity for the job?

**Reply.** Create one with a `name` and `organization_role` set to `developer`. In Python:

```python
service_account = client.organization.service_accounts.create(
    name="inference-worker", organization_role="developer"
)
```

The response is the new account, with `id`, `name`, `organization_role`, `created_at`, and `"type": "service_account"` among its fields. It will need the `reporting` membership as well.

For your stack, the accessor is `client.organization.serviceAccounts` in TypeScript and `client.Organization.ServiceAccounts` in Go, which C# shares. Java has `client.organization().serviceAccounts()`, PHP has `$client->organization->serviceAccounts`, and Rust keeps snake_case like Python with `client.organization().service_accounts()`.